Each Claude Consumption Unit is worth $0.01 USD, and it is the measure that Anthropic uses when it reports usage of Claude Models on Google Cloud (Anthropic managed) to Google Cloud. Anthropic does the metering. Google Cloud Marketplace does the billing, so the resulting charges appear on the customer's Google Cloud bill. As an example, 25,000 Claude Consumption Units correspond to $250 USD. No separate invoice arrives from Anthropic for this offering.